`resets_at` and `expires_at` are times in the JSON session data that Claude Code sends to a status line script, the shell script whose output appears in the bar at the bottom of the interface. Both act as update triggers. Claude Code re-runs the script when a rate-limit window reaches its `resets_at` time, and when a warm prompt cache reaches its `expires_at` time. In each case the time comes from the data the script last received.